**Total newcomer here. What should I already know or have before starting "Building with the Claude API"?**

Three things are listed as prerequisites for this Claude Academy course. First, you should be proficient in Python programming. Second, you need basic knowledge of handling JSON data. Third, you need access to an Anthropic API key, the credential used to authenticate requests to the API. The bar differs between the two skills: Python calls for proficiency, while the basics are enough for JSON. If you are new to programming, build up your Python first. Keep in mind that the course is labeled as retiring soon.